**I'm fine with Claude using skills from my `docs` MCP server, but I'd really like to be asked first, every single time. I often run Claude Code in auto mode, so I'm not sure that's even possible.**

It is. Put this permission rule in the `ask` list, using `/permissions` in the terminal:

```text
Skill(mcp__docs__*)
```

From then on you see a prompt each time Claude loads a skill from the server named `docs`. An ask rule applies in auto, plan, and `bypassPermissions` modes too. The rule format needs Claude Code v2.1.331 or later. One exception to know about: when you type a skill's command at the prompt yourself, or send it over Remote Control, the skill can load without approval.